Web fetch dynamic filtering, in which Claude runs its own code over fetched content before the content reaches context, has four uses where it is particularly helpful. It can extract specific sections from long documents, process structured data from webpages, filter relevant information out of PDFs, and reduce token costs on large documents. On Claude Platform it requires `web_fetch_20260209` or a later tool version, together with a Claude 4.6 or later model or Claude Mythos Preview. On Microsoft Foundry, deployments hosted on Anthropic support these versions, while those hosted on Azure do not.